**Avoiding the full hostname in every tunnel route key**

Repeating the tunnel's whole domain in each `routes` key is unnecessary once the proxy knows which suffix to remove. In MCP tunnels on Claude Platform (research preview), lookup tries an exact hostname match, then drops the base domain and compares what is left, so a key can be as short as `wiki`. The field that supplies the suffix is `tunnel_domain`, set to the base domain assigned to the tunnel. It is required whenever keys are bare subdomains; left empty, only complete hostnames that match exactly will serve as keys.